The moment an Anthropic employee views covered content, the moment Anthropic records that view, and the moment it shows up in the Compliance API Activity Feed can all differ. Appearance in the feed is usually soon after recording but is sometimes delayed. An Access Transparency `anthropic_access` activity stores the first two moments as RFC 3339 strings: the recording time in `created_at` and the time of access in `accessed_at`. In this excerpt the gap is about three seconds:

```json
{
  "created_at": "2026-06-08T17:12:09.812446Z",
  "accessed_at": "2026-06-08T17:12:06.478035Z"
}
```